**Q: What does `[1]` mean in a CAISey answer?**

It is a pointer to a citation. As Anthropic's Claude for Financial Advisors plugin explains in `ask-caisey.md`, a bracketed number such as `[1]` in an answer from CAISey, CAIS's assistant, points at an entry in that answer's `citations` list. The matching entry is the one whose `citation_number` is that number. The entry names three things: the document in `file_name`, its pages in `page_numbers`, and the citation's `citation_id`. To trace `[1]`, you look in the same answer's `citations` list for the entry whose `citation_number` is 1 and read the document and pages from it.